**We use Tenant Restrictions. To simplify our Claude Enterprise MCP tunnel rollout, can I bypass TLS interception for `api.anthropic.com`?**

No, leave that hostname intercepted. Tenant Restrictions is a feature for enforcing network-level access control, and when you use it with an MCP tunnel behind a TLS-intercepting forward proxy, two things are required. Keep `api.anthropic.com` under interception, and include the organization that owns the tunnel in the Tenant Restrictions list. Both hold whether you exempt the tunnel client from interception or inspect all connections. If you want an exemption, the hostnames it is meant for are the tunnel client's, `elm.relay.anthropic.com` and `maple.relay.anthropic.com`, scoped to the tunnel stack's egress addresses.